A phone app for tide charts lets sailors log in with their Claude account, and its developer is filling in the body of the logout request. The draft has slots for a connection identifier and a profile identifier, with nothing to put in either.

Neither value exists in signing in with Claude, a Beta Service that can change. A sign-in has no user profile, and its token response contains no `connection_id`. The revocation request, which ends tokens, takes `token` instead.

The tide app is a public client, meaning that it sends no client assertion. Its revocation request has exactly two fields: `client_id` and `token`. Sending `connection_id` or `user_profile_id` from a public client gets `unauthorized_client` from the revocation endpoint.

If the sign-in included `offline_access`, set `token` to the newest refresh token or the access token that came with it.